Before building Claude Enterprise MCP tunnel images that trust a TLS-intercepting forward proxy, you need that proxy's CA certificate on disk. Begin with a directory that has nothing in it, and use PEM as the format. Leave out any private key, and leave out every CA other than the forward proxy's. The name to give the saved certificate is `forward-proxy-ca.crt`.